Increasing gateway and proxy read timeouts to the value of `limits.model_call_timeout` (20 minutes by default) is the remedy for long replies that fail without streaming in self-hosted Claude Managed Agents. Some servers are in that non-streaming state purely through defaults. With the `gateway` provider, two formats leave the `streaming` setting off until someone enables it: `vertex-raw-predict` and `bedrock-invoke`. If streaming has been enabled for one of them, the streaming fix applies instead, which is to turn off the model gateway's buffering.